**Added a route on Docker Compose, connector still fails. What did I miss?**

*Claude Enterprise MCP tunnel. The subdomain in my connector URL matches the route, I'm fairly sure, yet the proxy never sees the request.*

On Docker Compose a matching route isn't enough: the subdomain must also appear under `servers` in `config/tunnel-client.yaml`. Check that file first. Then remember that the subdomain has to match a route in each install, so if the tunnel has several installs, look at all of them. An idle proxy fits this problem, because a request for an unknown name doesn't reach the proxy. Where you find a mismatch, either correct the connector URL or add the route.